**Where old chats and tasks appear**

A user of Claude Desktop on third-party platforms (3P) who looks for a previous conversation finds earlier chats and earlier tasks listed together in the sidebar. Neither kind is lost. The combined list comes with Unified Claude, the feature that replaces the choice between chats and agentic tasks with a single **Claude** tab and is on by default in current versions of the app.